**Project and tag parameters in the SDK and the `ant` CLI**

*Been building these Usage and Cost Analytics API URLs by hand, and I'm moving to the SDK and the `ant` CLI. What do the project params map to?*

Three parameters produce the same URL forms in the project reporting beta (header `analytics-usage-cost-2026-08-24`):

* `group_by` (CLI `--group-by`) takes whatever followed `group_by[]=`, such as `claude_project_id` or `tags.claude_project[cost_code]`.
* `claude_project_ids` (CLI `--claude-project-id`, singular) takes the project IDs to filter by.
* `tags` (CLI `--tags`) filters by project tag, nesting each key and its values under `claude_project`.

As JSON, a filter for the key `cost_code` with value `CC-4410` is:

```json
{"claude_project": {"cost_code": ["CC-4410"]}}
```

Spelling varies by language. Java and PHP use `groupBy`, while C# and Go use `GroupBy` and `Tags`.